Q: Task budgets, Claude API, Java. What wraps what? I have the class names but can't work out the nesting order.

A: Work from the inside out, in three layers. The budget itself is a `BetaTokenTaskBudget`. It goes into the `taskBudget(...)` method of a `BetaOutputConfig` builder, and that output config is handed to `.outputConfig(...)` on the request. In the Anthropic Java SDK the shape is:

```java
.outputConfig(BetaOutputConfig.builder().taskBudget(BetaTokenTaskBudget.builder()...))
```

The `...` marks where you finish the builders. Task budgets are a beta feature, so send the request with `client.beta().messages()` and build it with the `MessageCreateParams` class from `com.anthropic.models.beta.messages`. The non-beta package has a class of the same name, which belongs to `client.messages()`.